A long-running agent keeps "the savings from everything already cached", in Anthropic's words, when a tool's full definition is supplied partway through the conversation by a system message. On the Claude API, the piece of that mid-conversation system message that holds the definition is a `tool_addition` block. Anthropic released this in beta on September 22, 2026, as a way to change tools without invalidating the prompt cache.